**Decision guide: which Claude Agent SDK feature fits the need?**

These choices follow the Claude Cookbook's chief of staff agent, written in Python with `claude_agent_sdk`. Its helper `send_query()` wraps the agent loop.

**Someone should sign off before the agent does anything.** Use plan mode. With `permission_mode="plan"` passed to `send_query()`, the agent draws up a plan for approval ahead of any action. The notebook's final demo leaves that argument commented out, so copying the demo unchanged gives an agent that acts right away.

**One domain calls for an expert.** Use a subagent, a separate agent with its own instructions, tools and conversation history. The chief of staff hands financial analysis to `financial-analyst`, defined in `.claude/agents/financial-analyst.md`. Delegation needs `"Agent"` in `allowed_tools`. Before claude-agent-sdk 0.2 this tool was named Task, a name that is still accepted and that appears as `Task()` in the log of the notebook's final run.

**A record of the agent's activity is required.** Use hooks. In the notebook they provide guardrails and maintain audit trails of report edits and script runs.

**Different readers need the answer delivered differently.** Use output styles, which adapt the agent's communication to each stakeholder.

**Users keep typing the same long request.** Use a slash command, a shortcut such as `/budget-impact` that expands into a complete prompt.

**The agent needs an external service or data source.** Use a Model Context Protocol (MCP) server. MCP servers add custom integrations and outside data, taking the agent past what its built-in tools offer.